Each connect token for a Claude Enterprise MCP tunnel comes with an expiry, and that date matters to everyone who operates an install. The token is the credential that the tunnel client, a component of the tunnel stack, reads when it starts. Soon after the token expires, the client disconnects. When an Owner hands you a new token, record when it expires, then switch each install that still uses the old token over to the new one.